**Three rules for the `configs` object**

`configs`, on the `browser_toolset_20260801` entry for the Claude API's browser use tool, follows three rules. Every key is the name of a member tool. Every value holds no fields other than `enabled` and `defer_loading`. At least one member stays enabled. A request that breaks one of them is rejected with `invalid_request_error` before Claude runs. This entry satisfies all three:

```json
{
  "type": "browser_toolset_20260801",
  "configs": { "javascript_exec": { "enabled": false } }
}
```